Reviewing a pull request for a trucking cooperative's admin service, a senior engineer notices a required `ORG_ID` setting that the code loads and never uses. The author added it expecting to tell Anthropic which company's Slack setup each call should touch.

The setting can go. With the Claude Tag API, the beta that lets Claude Enterprise organizations manage Claude Tag in Slack, every request acts on the organization that the key belongs to, and no request names an organization. Choosing the key is how the service chooses the organization.

What deserves the reviewer's attention is the key itself. It must be an Enterprise Admin API key that belongs to the Claude Enterprise organization as a whole, carrying `read:claude_tag`, `write:claude_tag` or both. A key made in the Claude Console won't work.